**Mastercard Developers: a Claude marketplace plugin for Mastercard's APIs**

Mastercard Developers is a plugin listed in the Claude marketplace at claude.com/marketplace/plugins/mastercard-developers. Its tagline reads "Up-to-date Mastercard APIs, docs, and guides," and its purpose is to connect an AI assistant to Mastercard's developer platform. The listing page carries an "Add to Claude" link.

The listing describes the plugin as a server that gives AI agents live access to Mastercard's full API catalog. An API catalog here means the collection of Mastercard's programming interfaces together with the material that describes them. According to the listing, that access covers several kinds of content:

- endpoint specs
- request and response details
- authentication guides for OAuth 1.0a, OAuth 2.0 and Open Finance
- structured documentation with code samples

The word "live" matters to the plugin's stated purpose. A language model's training data is fixed at some point in the past, so what it remembers about an API can fall out of date. The listing says that with Mastercard Developers, agents "can discover services, retrieve integration guides, and generate accurate code without relying on stale training data." Those three activities, discovering services, retrieving guides and generating code, are the capabilities that the listing claims for agents using the plugin.